**Q: Cleanup job deletes a Claude telemetry destination and logs `id` from the response. That key's gone now. Bug?**

It's a rename. During the beta, the response to a request that deletes an OpenTelemetry destination (the OTLP endpoint registered to receive Claude API spans) identified it as `id`. Without the `anthropic-beta: telemetry-destinations-2026-08-11` header, that response uses `telemetry_destination_id`, so read that field instead.

Your job probably stopped sending the header. That happens if you removed it, or if you upgraded the SDK or CLI: the upgraded methods under `beta` still exist but no longer send it. Requests that do include the header still get `id` in the delete response.